When an agent's description of a wiki build conflicts with what the Managed Agents platform recorded, Anthropic's knowledge-wiki quickstart treats the platform's records as authoritative. The description in question is a reprint of the dynamic workflow, which the lead agent produces on request after the run, so it is that agent's account and nothing more. Users of this example in anthropics/claude-quickstarts compare the two in the notebook step titled "Check what ran".